Trigger, context and steering are the three decisions that lie behind any Claude Code routine, according to a session description from Code w/ Claude 2026. Attendees were told that they would learn those decisions and would watch a routine being built from beginning to end. A routine here means the feature said to make Claude Code work proactively on a developer's repo. The session offering this was "Stop babysitting your agents".